**My RAG bot gives wrong answers and I can't tell whether the search or the model is at fault. Does Anthropic show a way to test them separately?**

Yes. The Claude Cookbook guide "Retrieval augmented generation", published July 2, 2024, splits evaluation of a retrieval augmented generation (RAG) system into two Python functions. `evaluate_retrieval` looks only at the retrieval step and reports precision, recall, F1 and Mean Reciprocal Rank (MRR) for the chunks that were fetched. `evaluate_end_to_end` checks whether the final generated answer is correct, which covers the whole pipeline from retrieval to generation.

```python
avg_precision, avg_recall, avg_mrr, f1, precisions, recalls, mrrs = evaluate_retrieval(
    retrieve_base, eval_data, db
)
e2e_accuracy, e2e_results = evaluate_end_to_end(answer_query_base, db, eval_data)
```

These evaluations can take a while and may hit rate limits depending on your usage tier. Consider skipping the full end-to-end run to conserve tokens.